**Why don't my Anthropic SDK spans show the prompt?**

Out of the box, the Anthropic SDK's OpenTelemetry tracing runs in `metadata_only` mode, so seeing the text of prompts and responses in spans takes an opt-in. Set the environment variable below, or set the option `traces.content_mode` to `content` in code. Go developers call `option.WithOpenTelemetryTracesContentMode()`, Rust developers use `Traces::content_mode()`, C# has `Traces.ContentMode`, and TypeScript, Java and PHP write `traces.contentMode`. The variable is overridden if the client is passed `open_telemetry`.

```bash
export ANTHROPIC_OPEN_TELEMETRY_TRACES_CONTENT_MODE=content
```